Workspace keys, the legacy Developer API keys on Claude Platform, have three possible successors, and the place where the code runs selects among them:

- A workload with an identity provider moves to Workload Identity Federation.
- Code that you run on your own computer moves to CLI sign-in.
- Any other code moves to a personal key or a service account key.

The first option needs no long-lived key.